**`hooks modules a person installed wait for the rollout switch in this process`**

This Claude Code refusal message appears in the debug log after `hooks module`, the mod's name, and `not loaded:`. In a cloud session, it means your mods are waiting to load, and the remedy is to send another message. Two signs call for a different response: the line includes `could not be read`, or you see `Mods you installed aren't running in this session`. In either of those cases, start a new session instead.